`sandbox_egress_restricted` is an error code that the Claude API's Add Workspace To Service Account endpoint (`POST /v1/organizations/service_accounts/{service_account_id}/workspaces`) can return. It comes with HTTP status 403 and appears in the response body as the value of `error.details.error_code`. The endpoint can also return the general HTTP errors that any method of the API may produce.